The author of an eval for a Claude application can respond to an audit finding only if it says where the problem is. A case set may hold hundreds of items, and a comment like "some labels may be stale" does not identify any of them. What makes the finding usable is a specific reference: the transcript line, the case ID, the function or the file. Supplying that reference is what citing evidence means in an eval audit.